In the openshell-policy threat model (anthropics/claude-quickstarts), two kinds of misbehaviour by a Claude Managed Agents agent are held by its starting policy, the network rules its OpenShell sandbox begins with. An agent that makes a mistake or wanders is held by that policy, which is close to what the task uses, and by the ceiling, the signed maximum access. An agent that follows injected instructions in the Run phase, when proposals are off, is held by its starting policy, which it cannot widen.